**`webhook_endpoint_id` path parameter**

`webhook_endpoint_id` is the path parameter of the Claude API's Update Organization Webhook Endpoint operation. It is a string containing the ID of the webhook endpoint to update, and its maximum length is 2048.

```
POST /v1/organizations/webhooks/{webhook_endpoint_id}
```

The operation belongs to the organization webhook endpoints beta. It requires `anthropic-beta: webhooks-2026-10-07`, returns `404` until Anthropic turns the feature on for the organization, and is not available when HIPAA readiness is enabled.